Daniel manages an office of six paralegals. He has worked out a good set of instructions for having Claude summarize meeting notes, and he has been emailing the text around so that colleagues can paste it in. Some forget, and some use an old copy.

He can put the instructions into a custom skill, a folder whose `SKILL.md` file holds a short description of the task and the instructions Claude follows. The skill is written once. After that, Claude applies it whenever a request matches the skill's description, both for the author and for anyone the author shares the skill with.

So Daniel describes the skill as summarizing meeting notes in the office's format, moves his emailed text into the instructions, and shares the skill. When he or a paralegal who has it asks for such a summary, Claude follows those instructions.